**Q: I assumed running /entity-compliance with no flag would show me upcoming deadlines. Is that how it works?**

No. In the entity-compliance skill of Anthropic's corporate-legal plugin, no flag behaves like `--init` and runs Mode 1, which initializes the tracker from the entity table. Upcoming deadlines and overdue items come from `--report`, which is Mode 2. The remaining flags route this way:

- `--update` runs Mode 3a for a manual status update, or Mode 3b when you add `--from-report` and upload a report.
- `--sweep` runs Mode 3c, which walks through unknown or overdue items one by one.
- `--audit` runs Mode 4, a full health audit.
- `--export` runs Mode 5, which produces a CSV or table export.